Setting up app connectors one by one and describing the team's way of working at each new session are the tasks that a pre-built toolkit removes in Claude Cowork. The user installs the toolkit for a given role or workflow, and Claude then knows that workflow's vocabulary, its steps, and the outputs expected from it. This toolkit is what Claude Cowork calls a plugin.